At a boat rental marina, Claude may request that a slip be reserved, but the Go backend must decide case by case whether the reservation actually executes. Conditional execution is a reason to write the Claude API tool loop by hand, and in the Anthropic Go SDK that takes four steps.

First, declare each tool as a `ToolParam`, wrapped in `ToolUnionParam` for the request's `Tools` slice:

```go
reserveTool := anthropic.ToolParam{
    Name:        "reserve_slip",
    Description: anthropic.String("Reserve a marina slip"),
    InputSchema: anthropic.ToolInputSchemaParam{
        Properties: map[string]any{
            "slip": map[string]any{"type": "integer"},
        },
    },
}
tools := []anthropic.ToolUnionParam{{OfTool: &reserveTool}}
```

Second, after each `client.Messages.New` call, look at the response's `StopReason`. Third, run the requested tools in your own code, which is where the marina's rules apply. Fourth, send the outputs back to Claude as `tool_result` blocks and go around again. Where no approval, custom logging or conditional execution is needed, the beta tool runner is the recommended route instead.